When a jazz musician quotes another song, only listeners who know it catch the quotation. That is the model offered for the concept Claude embeds in a piece of generative art. Viewers who know the subject are meant to sense the reference intuitively, and other viewers are meant to see a masterful composition and nothing that calls attention to itself. The hidden reference should add depth while staying unannounced. This guidance and the jazz analogy appear in the algorithmic-art skill, published in Anthropic's anthropics/skills GitHub repository.